The Claude Security plugin's continue-scan recipe has Claude follow none of the advice in a Claude Code refusal of the resumed `Workflow` call. The response depends on the reason. Run still running: stop nothing and wait for its result. Run not yet exited: tell the user to retype the command in a minute. Journal not on disk: say that only the session that ran the scan can continue it. Disallowed by the user, permission mode or classifier: remove nothing and say the scan can be continued once the call is allowed. Any other reason leads to "No way on", the ending for scans that cannot continue.